Within the Haiku line, one model breaks text into tokens the same way that Claude 4.7 and later models do, and that model is Claude Haiku 5.5. It adopted their newer tokenizer, the part that converts text into countable tokens. A developer moving from Claude Haiku 4.5 therefore meets a different token count for unchanged prompts, roughly 30 percent higher, which is the increase seen on every model with this tokenizer.